**SharePoint's search box finds my file instantly. Claude, connected to the same work account, comes up empty. Now what?**

That mismatch is a case for your Microsoft 365 administrator. When SharePoint's own search returns a document that Claude's Microsoft 365 connector can't find, ask the administrator to read the Claude help center entry "Claude doesn't find files that SharePoint search finds": https://support.claude.com/en/articles/12542951-set-up-the-microsoft-365-connector#h_cfbc8cb240

A few checks are available to you as well. Ask Claude for the document by its exact filename, name the SharePoint site where it's stored, and wait and retry if it was uploaded recently, since new documents can take time to index.